While going through her bank activity, a café owner notices that one dairy delivery seems to have been paid for two times. The supplier never mentioned it, and she wonders how it happened.

Anthropic's Small Business plugin describes this pattern in the gotchas file of its ap-processor skill. The skill calls duplicate payment the most expensive thing that goes wrong in accounts payable, the handling of bills a business owes. It also calls it quiet, since the vendor rarely phones to say that it was overpaid.

The file's example of the cause has three steps. An invoice arrives by email as a PDF and is staged, meaning entered, as a bill. Later, the same invoice shows up as a line on the vendor's statement, and because that line carries a different reference it is staged as a second bill. Then both get paid.